**Q: In Shahboz Ibragimov's agent setup at Anthropic Japan, how do new leads get assigned to reps in the morning?**

A: An agent named Furiwake ("sorting") handles that. It is the first to run among the Nakama, the fleet that Ibragimov built on Claude Managed Agents and described in October 2026. Furiwake reads the daily inbound queue and routes each lead to the right rep on the team. When assigning, it balances the number of leads and the priority of each one, and it checks who is in that day. The aim is for every lead to have an owner before anyone starts work. After each run, Furiwake posts a report to a dedicated Slack channel showing every lead that came in and every lead assigned, which lets Ibragimov track the handoff.